Two minutes after asking for an intermediate Spanish exam paper, a teacher on a language school's platform sees that the class is actually for beginners. She wants to halt the job and restate it in the same workspace.

The exam is being built as an outcome in Claude Managed Agents (beta), a goal graded against a rubric over several iterations. Sending a `user.interrupt` event pauses the active outcome. It is marked `result: "interrupted"` and the session goes `idle`, ready for a corrected `user.define_outcome` or an ordinary conversational `user.message`.

The `interrupted` result arrives in a `span.outcome_evaluation_end` event even if grading hadn't started. In that case `outcome_evaluation_start_id` is an empty string, so check it before using it as a lookup key. There is one exception: if the session is paused at its budget, the interrupt is accepted and ignored, and the outcome stays active.